**Claude Tag in direct messages**

Claude Tag, Claude's app for Slack, treats one-to-one DMs as a surface separate from channels. When a member who has connected a Claude account sends a DM, that conversation runs on the member's own account. When the sender has not connected a Claude account, the DM can bill to the organization. Group DMs follow their own rule: work that Claude Tag does in a group DM bills to the organization.